**Q: Can someone show me the Python calls for setting up the environment and the agent in Claude Managed Agents?**

A session needs both: the environment is the container the agent runs in, and the agent holds the model, system prompt and tools. With the Anthropic Python SDK, both calls live under `client.beta`, since Claude Managed Agents was in public beta as of April 2026:

```python
environment = client.beta.environments.create(
    name="shopping-demo",
    config={"type": "cloud", "networking": {"type": "limited"}},
)

agent = client.beta.agents.create(
    name="Personal Shopper",
    model="claude-sonnet-4-6",
    system="You are a personal shopping assistant for a retail brand.",
    tools=[
        {
            "type": "agent_toolset_20260401",
            "default_config": {
                "enabled": True,
                "permission_policy": {"type": "always_allow"},
            },
        }
    ],
)
print(agent.id)  # agent_01...
```

The agent's `id` starts with `agent_`. Both objects can be reused across many sessions.